**Telling Claude that text came from outside**

When a tool hands Claude an email, ticket, build log, or fetched page, the result should state the origin of that text. The developer's code writes the statement and places it in the same `tool_result` block as the text. For an email, the note could identify the content as a message body written by an outside sender. Stating the origin is one of the practices that reduce, though don't eliminate, prompt injection risk with async tools, the Claude Messages API feature for delivering slow results later.